**Getting a reviewer to read a Claude eval's cases**

The goal of presenting eval inputs is that the owner of the Claude app actually reads them, so matching the owner's workflow comes first. An existing viewer, a favorite notebook or a markdown convention for prompts and transcripts is the best place for the cases. The default otherwise is a markdown file: a table with `id`, `tags`, `expected` and any attachment's path, followed by a section for each case holding its input text inside a fenced block.